To see a large tool argument while Claude is still producing it, a streaming Claude API client needs the default buffering of tool input disabled. Once buffering is off, the first piece shows up right away, later pieces follow as they are generated, and each piece is longer. This is configured one tool at a time, by adding the following field to a user-defined tool's definition:

```json
"eager_input_streaming": true
```